The "Goldilocks Test" in the Parameter Fixation Strategy (scientific-problem-selection skill, Anthropic's Bio-Research plugin) describes both an under-constrained project and a well-constrained one. Too few fixed parameters means 0–1 very broad project choices, signaled by paralysis about where to start, a very generic statement such as "Do impactful work in...", avoiding commitment and decision fatigue. "Just right" means 1–2 well-chosen parameters: the scientist has creative constraints, can articulate why this constraint matters, has alternatives if one approach fails, and is energized by the constraint.